**Q: How do you name an MCP extension? Can I just call mine `oauth-client-credentials` or something short like that?**

A bare name won't do, because the vendor prefix is mandatory. Every Model Context Protocol (MCP) extension is identified by a unique *extension identifier* made of two parts separated by a slash:

```
{vendor-prefix}/{extension-name}
```

The official OAuth Client Credentials extension, for example, is identified as:

```
io.modelcontextprotocol/oauth-client-credentials
```

Here `io.modelcontextprotocol` is the vendor prefix and `oauth-client-credentials` is the extension name. Extension identifiers follow the same rules as MCP `_meta` keys, with the prefix required. If you already know how `_meta` keys are formed, apply those rules and always include the prefix.